Meta Ads by OG: Facebook & Instagram Ads is a plugin listed in the Claude marketplace. It connects a user's Meta ad account to Claude, so that Facebook Ads and Instagram ads can be run from Claude. The listing opens with the instruction "Connect your Meta ad account and run Facebook Ads and Instagram ads from Claude" and offers an Add to Claude link. The plugin includes a component named meta-ads.